`migration/cost-log.tsv` receives one timestamped line from the gap inventory step of Anthropic's Claude Code Migration Kit. If the file is absent, Claude creates it with this header:

```
step\ttimestamp\twall_clock_min\ttokens\tsubagents\tmodel
```

Entries are plain tab-separated values without `key=` prefixes. Real values are used where available, and `unknown` is written where they are not. The step number and values vary from row to row, but the format does not.